**Q: I found a file called FRONTEND_AESTHETICS_GUIDE.md in one of Anthropic's re:Invent repos. What is it for?**

It is a prompt guide for getting better-looking user interfaces out of Claude. The file is `prompts/FRONTEND_AESTHETICS_GUIDE.md` in the GitHub repository `anthropics/riv2025-long-horizon-coding-agent-demo`, which Anthropic built for the AWS re:Invent 2025 demo. The guide's own claim is that targeted prompting "dramatically improves Claude's frontend generation," and it says that each of its prompt blocks can be used to generate more interesting frontend outputs. Note that the repository is archived and no longer maintained. Its code is provided as-is for reference, with no further updates, bug fixes or security patches.